**Four tagged blocks leave no room for a fifth breakpoint**

Say a legal-research tool on the Claude API already marks four content blocks with `cache_control`. The team then adds this at the top level of the request and receives a 400:

```json
"cache_control": {"type": "ephemeral"}
```

The added field requests automatic caching, which needs a breakpoint of its own, while a request is limited to 4 in total. Removing one explicit marker frees the breakpoint slot that automatic caching consumes.